**`"error"` compared with an unset value**

`"error"`, given as `thinking.block_binding.prefix_mismatch_behavior` under the beta header `thinking-binding-controls-2026-08-01`, has the Claude API reject any request that fails the prefix check. The 400 error names the first invalid thinking block. Omitting the setting or sending `null` hands the outcome to the receiving model: Claude Opus 5.6 returns a 400 error, while Claude Opus 5.5 might return one or might not. The prefix check fails when `system`, `tools`, or an earlier message changed after a block was produced.

```json
{"block_binding": {"prefix_mismatch_behavior": "error"}}
```

That fragment belongs inside `thinking`.